Dana's material for the Northwind deal is scattered: a spreadsheet on her desktop, meeting notes in Downloads, a proposal somewhere in between. She wants Claude to use all three and leave its briefing where she will find it. Claude Cowork handles this with a working folder. Dana drags the files she will use, meaning the mutual action plan, her own notes and the proposal, into one folder on her machine. Hers is `Accounts / Northwind / calls`, holding `mutual-action-plan.xlsx`, `call-notes-apr10.docx` and `proposal-v2.pdf`. She then points Claude at that folder in Cowork's chat bar. Claude reads from the folder and writes the prep sheet back to it, so the sheet ends up beside the documents it was built from.